A cloud administrator, Renée, has Claude draft configuration snippets in JSON. To see whether a prompt change helped, she pastes each result into an editor and looks for red underlines, which gets tedious after a few dozen test cases.

A code grader can do that check automatically. The Claude Academy course "Claude with Google Cloud's Vertex AI" teaches code-based grading, in which a function tries to parse the model's output and turns the outcome into a score. For JSON, the Python validator relies on `json.loads` and catches `json.JSONDecodeError`:

```python
import json

def validate_json(text):
    try:
        json.loads(text.strip())
        return 10
    except json.JSONDecodeError:
        return 0
```

Output that loads as JSON scores 10, and output that raises the decode error scores 0. Renée runs it on every test case whose `format` field is `"json"`. Whether the snippet addresses the task accurately is a separate question that a model grader answers.